"What do I need before this script will run?" asks a new hire at a ferry operator, who has inherited a Python job for clearing Claude's data from retired route-planning Slack channels.

The job calls the Claude Tag API, so the first requirement is the plan: only Claude Enterprise organizations can use it. The API is a beta feature, and its beta header is `experimental-claude-tag-2026-10-21`. The second requirement is the credential. This Python SDK sample needs the Enterprise Admin API key in the `ANTHROPIC_API_KEY` environment variable:

```python
client = anthropic.Anthropic()

deleted = client.beta.organization.claude_tag.slack_channels.delete(
    "slch_011CZkZmRt4vNq8sHbYw2KdX"
)

print(deleted.slack_channel_id)
```

The argument is the channel's `slch_` ID. The new hire shouldn't test against a live channel, because a removal can't be undone and deletes the channel's configuration, sessions, memory, routines, and artifacts.